With `output-300k-2026-03-24` enabled, a request in a Claude Message Batch may set `max_tokens` up to 300,000. Message Batches are Messages API requests processed asynchronously through `POST /v1/messages/batches`, and this beta feature serves batches that must return very long outputs. Support depends on the model: the higher cap holds on supported models only, and both Claude Opus 5.6 and Claude Sonnet 5.6 are excluded from that group.